`slow_down` is the error code Zoom's token endpoint sends during Device Authorization Flow polling to ask the device to poll less often. The device should lengthen its polling interval by 5 seconds and continue polling. The partner-built Zoom plugin (anthropics/knowledge-work-plugins) keeps the interval in milliseconds in `currentInterval`, so its branch for this case adds 5000 before rescheduling the `poll` function:

```javascript
if (errorCode === 'slow_down') {
  // Zoom wants us to slow down, increase interval by 5s
  currentInterval += 5000;
  setTimeout(poll, currentInterval);
}
```